**Decision guide: how the commercial-legal cold-start interview branches**

The cold-start-interview skill in the commercial-legal plugin of Anthropic's claude-for-legal GitHub repository changes course according to what a team can supply. Three forks appear in Parts 3 and 4.

**Does the team have an escalation document?** Part 3, which takes about 1-2 minutes, opens by asking for an escalation matrix, approval thresholds document or delegation of authority. A team- or department-level version is preferred as the baseline, and personal overrides are handled separately.

- If one is shared, Claude is told to read it, extract the matrix directly, confirm ambiguous points and skip the questions.
- If none exists, Claude asks the escalation questions. At the end it offers to format the same content as a standalone escalation matrix that can be circulated, posted on the wiki or handed to someone new.

**Where are fully executed contracts stored?**

- In a CLM (contract lifecycle management system): record the system's name and its term for the "executed/signed" status.
- In Drive or SharePoint: record the exact folder path or shared link.
- Scattered, or in no single location: record "manual upload." The agent will then prompt the attorney every time it runs.

**How good is contract visibility?**

- With a CLM or good visibility, the target is 5-10 signed agreements, and 20 is better.
- With poor visibility, meaning scattered Drive folders and no CLM, Claude accepts whatever the team can pull together. Templates plus even 3-5 agreements count as better than nothing, on one condition: every section of the practice profile, the document the interview writes about the team, must carry the flag [LIMITED DATA — N agreements reviewed].